"Where do I switch on the not-yet-final stuff?" asks a new hire on a music-practice coaching app. All of the app's Python code calls `client.messages.create(...)`, and the team would like to try newer Claude functionality and send feedback on it.

Such functionality arrives as beta features. In the Anthropic Python SDK, most beta API features are reached through the client's `beta` property, so the call becomes `client.beta.messages.create(...)`. A second step enables the particular feature: its beta header, a string that identifies the feature, goes into the `betas` list when the message is created.

This example uses the header for the context editing beta with Claude model `claude-opus-5-6`; a different feature needs its own header in that list.

```python
response = client.beta.messages.create(
    model="claude-opus-5-6",
    max_tokens=1024,
    messages=[{"role": "user", "content": "Hello, Claude"}],
    betas=["context-management-2025-06-27"],
)
```